**Q: Totally new to building with Claude. Claude Academy has a bunch of courses and I don't know which to open first. Any official recommendation?**

Yes. The Claude Platform page on Claude Academy, at academy.claude.com/products/platform, groups three courses under a "Start here" heading. They are Claude Platform 101, Building with the Claude API, and Introduction to Model Context Protocol. The first gets you going from your first API call, the second covers the wider range of working with Anthropic models through the Claude API, and the third teaches you to build Model Context Protocol (MCP) servers and clients. Additional courses and articles appear further down the same page under "Learn more".